**Q: Which Gmail search terms is review-reputation supposed to use?**

Claude is told to use the full seed list of search terms kept in the skill's `sources.md` file. The review-reputation skill is part of Anthropic's Small Business plugin, in the anthropics/knowledge-work-plugins repository on GitHub. Its guidance gives this as an example of a bad search when used alone:

```
refund cancel unhappy
```

Three terms like these are too narrow, because customers often describe a bad experience in other words. The seed list in `sources.md` includes phrasings like "took forever" and "never again," which is how a 1-star experience often reads in an email. The instruction is to use that whole list, not a short selection of obvious complaint words.